When a participant pauses a screen share, a Windows app using the Zoom Video SDK's Canvas API keeps its subscription and can optionally display a "Paused" overlay. That state is reported as `ZoomVideoSDKShareStatus_Pause`. In the Zoom plugin guide's sample, unsubscribing happens when sharing ends, signaled by `ZoomVideoSDKShareStatus_Stop`. Subscribing is triggered by either a new share or a resumed one, and both cases run the sample's subscribe helper:

```cpp
case ZoomVideoSDKShareStatus_Start:
case ZoomVideoSDKShareStatus_Resume:
    SubscribeToShare(pShareAction, userName);
    break;
```